Messages are finally flowing into a support-analytics dashboard from a live Zoom call, and a junior engineer has to sort them: spoken text goes to one queue, typed messages to another, sound to a third. All she sees is a number on each message.

That number is `msg_type`, and the RTMS connection reference in the Zoom Plugin, a partner-built Claude plugin in Anthropic's knowledge-work-plugins repository, maps it. Zoom RTMS delivers media data over WebSockets under five message types:

| msg_type | Media type |
|---|---|
| 14 | Audio |
| 15 | Video |
| 16 | Screen share |
| 17 | Transcript |
| 18 | Chat |

She routes 17 to the transcript queue, 18 to the chat queue and 14 to the audio pipeline. These messages arrive after the client has finished both handshakes and sent Ready to Receive (msg_type 7).